**Should Spanish and Japanese tickets score exactly as well as English ones in our Claude routing eval? English is our main support language, and I was going to fail the build on any gap.**

The standard benchmark is looser than zero gap. For multilingual handling, meaning Claude's ability to route tickets accurately in several languages, the goal is an accuracy drop of no more than 5–10 percent for non-primary languages.

Measure routing accuracy for each language, then compare Spanish and Japanese, your non-primary languages, against English. A drop that stays within 5–10 percent meets the target, while a larger one means the routing misses this criterion for that language.